Customization, as a factor in choosing an embeddings provider for work on Claude Platform, means the options a vendor gives for adapting its models. Those options take two forms: continued training on private data, and specialization of models for very specific domains. Either can improve performance on unique vocabularies. An embedding is a numerical representation of text, and Anthropic does not offer a model that produces one, so customization is something to check with each outside vendor.